**A whole handbook in every prompt**

Kofi builds an assistant for bicycle mechanics and pastes the full service handbook into each Claude API request, though most questions concern one part.

Moving a large reference document behind a tool or skill cuts that cost, since the model fetches the piece it needs. Kofi should skip this in two cases: when each call needs most of the document rather than a section, or when his eval shows misses on cases that hinge on rules the model has to go looking for.

The August 2026 Claude Cookbook cost-optimization guide hit the second case. With Sonnet at medium effort, putting a claims manual behind a `read_manual` tool cost about $0.021 per task but scored 9/10 in both trials. An explicit cache breakpoint on the system prompt cost about the same and scored 10/10. Through a tool, the model sees only the parts it thinks to fetch.